# Common Misreadings of the MCP Governance Working Group's Commitments

Newcomers to the Model Context Protocol (MCP) Governance Working Group (WG) can misread what its charter commits the group to. Each entry pairs a mistaken belief with the correction.

**"The Code of Conduct reporting path is already formalised."**
The charter lists formalising the Code of Conduct reporting and handling path as a Planning item with a target of 2027-03-31. Its champion is still to be determined. The onboarding and mentorship culture doc is in the same position, with a target of 2027-04-30.

**"The group fails if it gets no Code of Conduct trend report."**
Receiving an aggregated, anonymised trend report from the formalised handling body, one that informs policy revision, is only a stretch goal. It is tracked, but success does not depend on it.

**"Notes are needed only for important meetings."**
The six-month criteria (by 2027 Q2) require the GitHub Discussions category "Meeting Notes - Governance WG" to be live and to hold notes from every monthly working session that took place.

**"The Lead must attend every leadership meeting."**
The six-month threshold is at least 4 attendances at the monthly meeting of Core Maintainers plus Working Group and Interest Group leads.

**"An empty agenda is a reason to cancel."**
By 2027 Q4, the twelve-month criteria expect no session cancelled for lack of an agenda in the preceding 6 months, or else a documented cadence change.

**"Advice to Core Maintainers goes unrecorded."**
Another twelve-month criterion asks that the WG's advisory inputs be documented in at least 1 contested governance decision.